**Q: How do I deploy a claude-for-legal managed-agent template?**

From the `managed-agent-cookbooks` directory of anthropics/claude-for-legal, run the deploy script with the template's slug, which is its short name, such as `reg-monitor`:

```
../scripts/deploy-managed-agent.sh <slug>
```

The script does three things. It uploads the skills, creates the leaf workers (the subagents that the template's orchestrator calls), and sends `POST /v1/agents` with the resolved config. Two files that ship with each template are worth reading first: `steering-examples.json`, and a per-agent README that covers that agent's security tier and its handoffs. The templates are starting points, so expect to adapt one to your own systems before it works.